**`parentSettingsBehavior` when disabling updates on a host**

`parentSettingsBehavior` set to `"merge"` keeps a host's first Claude Code managed settings from replacing the policy that Claude Desktop on third-party (3P) supplies:

```json
"parentSettingsBehavior": "merge"
```

It comes into play when an administrator stops automatic plugin updates on a single SSH or WSL host. That is done by setting `DISABLE_AUTOUPDATER` to `1` in the `env` block of Claude Code's managed settings on the host. If the host had no managed settings before, the new ones need both entries.